The signature-request skill belongs to the Legal Productivity Plugin, which Anthropic publishes in its GitHub repository anthropics/knowledge-work-plugins at `legal/skills/signature-request/SKILL.md`. Its job is to prepare a document for e-signature and route it. To do this, it runs a pre-signature checklist, configures the order in which people sign, and sends the document for execution. The plugin is built for in-house legal teams and assists with legal workflows without providing legal advice.